The supervisor of a home-repair scheduling desk wants staff to text customers from the job list. She also wants a wall display showing phone activity as it happens. The desk runs on Zoom Phone.

The `build-zoom-phone-integration` skill in the partner-built Zoom plugin, part of Anthropic's knowledge-work-plugins repository, describes a scenario for each request. For texting, it lists an SMS engagement workflow built with `zoomphonesms://` and `zp-sms-log-event`. The first of these is a URI scheme, the approach the skill prescribes for SMS launch from an external UI such as her job list. For the display, it lists a real-time operational board driven by `phone.*` webhook events. SMS readiness is among the account prerequisites in the first step of the skill's lifecycle pattern, so that comes before building the texting workflow.